Bogdan, a site reliability engineer, automated an update to a runbook page in Confluence Cloud. Reading the page works, but saving the new text returns `409 Conflict`, even late at night when nobody else is editing.

He left out the version bump. According to the confluence-api skill's endpoint reference in Anthropic's claude-tag-plugins repository, every PUT to pages, blog posts, comments or properties must carry a `version.number` one greater than the version that was read. The reference calls forgetting this the #1 source of `409 Conflict`.

So Bogdan reads the page with `GET /api/v2/pages/{id}`, notes its version number, adds one, and sends the update:

```
PUT /api/v2/pages/{id}

{"id","status","title","spaceId","parentId","body":{...},"version":{"number":<version you read + 1>,"message"}}
```

If the page he read was at version 7, the PUT carries 8. His scripts for comments and blog posts need the same step.